**I deleted and reinstalled a bad file under `/usr/libexec/claude-desktop-ssh`. Am I done, or should I kill every Claude process on the host to be safe?**

Neither. After replacing a file or folder that holds Claude Desktop's preinstalled remote server or Claude Code on a Linux SSH host, three steps remain:

1. Repeat the check of owners, modes and checksums, signed in as an SSH user.
2. List what still runs from `/usr/libexec/claude-desktop-ssh`.
3. As root, end each program whose line ends in `(deleted)`, for example with `kill`.

Ending a program also ends the work that runs under it. Only the programs marked `(deleted)` should be ended, so leave the other ones running.